# Renewal Watcher: purpose, lineage and trust boundary

Renewal Watcher (`renewal-watcher`) is a Claude Managed Agent template in Anthropic's GitHub repository anthropics/claude-for-legal. It scans a legal team's contract repository for upcoming renewal and cancel-by deadlines and cross-references them against the team's playbook. It flags three kinds of contract: those with upcoming deadlines, those that deviate from the playbook, and those that hit an escalation trigger. The result is a written alert report.

The template is the cookbook for `POST /v1/agents` and is paired with the commercial-legal plugin. It is built from the same material as the `renewal-watcher` Claude Code agent and the `renewal-tracker` skill. Its README calls it a "cookbook, not a product." Ironclad is assumed as the CLM (contract lifecycle management system) of record because the paired plugin assumes it. Teams on Agiloft, Ironclad alternatives, iManage or a Google Drive of signed PDFs should swap the MCP (Model Context Protocol) endpoint accordingly.

Contract text, counterparty messages and CLM comments are all treated as untrusted input, and the design answers with three-tier isolation. Only one worker, `repo-reader`, touches untrusted documents. Its tools are limited to `Read` and `Grep`, its ironclad and gdrive connectors are read-only, and its imanage connector is off by default. It returns length-capped, schema-validated JSON.

Work leaves the agent through a `handoff_request`, which the orchestrator routes. Besides Slack delivery, a request can go to the `deal-debrief` agent when a post-signature deviation check is needed, or to `playbook-monitor` when renewal-time deviations accumulate into a pattern. Named agents never call each other directly, because routing is the orchestrator's job.